**Near-miss review: an admin login on a laptop that routes through a gateway**

*Setting.* Marta, an organization admin, used the beta Anthropic Terraform provider against the Claude API. Her shell profile exported `ANTHROPIC_BASE_URL` with the address of a team gateway, along with an old `ANTHROPIC_API_KEY`.

*What happened.* To add workspace members she needed an organization-level credential, so she ran this login, which works for organization admins only:

```sh
ant auth login --profile admin --scope org:admin --base-url https://api.anthropic.com
```

A colleague stopped her before `terraform plan` and found four gaps.

1. An `admin` profile already existed from an earlier login. Profiles keep the base URL of their first login, so the follow-up was `ant profile set base_url https://api.anthropic.com --profile admin`.
2. With `ANTHROPIC_BASE_URL` naming the gateway, the provider could have sent the admin token there. Every Terraform command needed a prefix, as in `env -u ANTHROPIC_BASE_URL terraform plan`.
3. Her provider block did not set `profile`, so the exported key would have taken precedence over all profiles without any warning. `ANTHROPIC_AUTH_TOKEN` has the same effect.
4. The login had made `admin` the active profile, and she had not written down which profile `ant profile list` marked with `*` beforehand.

*Recovery.* Her next task was an `anthropic_beta_agent`, a Managed Agents resource that needs a credential acting in one workspace. The usual way back is `ant profile activate <profile>` with the profile noted before the admin login. If nothing was marked, or `admin` itself was, another workspace login is activated in its place. Marta's machine turned out to have no workspace login, so she created one with `ant auth login --profile default`.